With `ant apply`, the Anthropic CLI takes agent and environment definitions kept as version-controlled files and syncs them to Claude Managed Agents.

```bash
ant apply
```

This is the recommended way to manage those two kinds of resources. Creating them in code, for example through `client.Beta.Agents.New` or `client.Beta.Environments.New` in the Anthropic Go SDK, remains available, but that route is intended for cases in which provisioning has to happen programmatically.